A team building an invoice-processing product tracks its customers with IDs in its own database only. Those customers will apply to Anthropic for zero data retention (ZDR), so the Claude API needs a way to tell whose request is whose.

User profiles on Claude Platform do this. The vendor creates a user profile for each end customer (each of its customers) with `access_type` set to `application`, which is the default. It then attributes each request for that end customer with the user profile's ID.

The field's spelling varies by language:

| SDK or tool | Field |
|---|---|
| Java, PHP | `accessType` |
| C#, Go | `AccessType` |
| CLI | `--access-type` |

If the team's backend is in Go, it sets `AccessType`, while a setup script that uses the CLI passes `--access-type`.